Claude in Microsoft Foundry connects Azure customers to Claude models while keeping access and payment inside Azure. Requests use Azure-native endpoints and Azure-native authentication. Usage is paid for through the Azure Marketplace, where it is billed in Claude Consumption Units. Cost management takes place in the customer's Azure subscription. The deployment types offered in Foundry resources are Global Standard and US Data Zone Standard.